# Scope creep in coding agents built on Claude Fable 5.1

Give Claude Fable 5.1 an open-ended feature to implement and it delivers the feature, but the change sometimes contains more than was requested. Three kinds of extras appear: repairs to code near the change, extensions to behavior the task never mentioned, and a larger number of committed test files than the change justifies. The model responds well to being told what to leave out. An explicit instruction cuts unrequested additions and committed test code substantially, and task success shows no measurable change.

An effective instruction handles two separate problems.

The first is side work. If the model comes across an existing bug, a performance concern or unmentioned behavior, it should not fix, optimize or extend it, except when the requested behavior cannot function otherwise. The finding goes into the summary as a follow-up. Ambiguity gets similar treatment: the model builds the one interpretation that the task's wording and the surrounding code support most directly, records that assumption in the summary, and skips the alternative interpretations.

The second is test volume. The model can verify its work any way it likes, but scratch scripts and quick checks do not have to be kept and should not become permanent test files. Tests are committed in two cases: the task asks for them, or the repository already keeps tests for that kind of change. Their size should match neighboring test files, at roughly one focused test for each stated behavior.

The instruction ends with a sentence marking its own limits: "This is about extras only: implement every behavior the task asks for, completely."